**Reusing an off-the-shelf log client against the Compliance API**

Existing tooling for the tlog-tiles standard can work out inclusion and consistency proofs for Anthropic's Access Transparency transparency log (beta) with no call to the proof endpoints, provided it supports ECDSA note keys. Wrap it so that requests carry the `x-api-key` and `anthropic-version` headers. With a parent-organization key, add the `organization_id` parameter as well. The data such a client computes from is the log's primary interface, its hash tiles.